An organization webhook endpoint defined with the Anthropic Terraform provider must say two things: where deliveries go and which event types are delivered. The destination is an HTTPS address given in `url` (String, Sensitive). The event types, at least one of them, are given in `enabled_events` (Set of String). These two are the required arguments of the `anthropic_beta_organization_webhook` resource.

```terraform
enabled_events = [
  "user_profile.enforcement_action_resolved",
]
url = "https://example.com/anthropic-webhooks"
```